**Three actions compared: enroll_in_sequence, add_to_call_list and export_to_crm**

Common Room's contact-actions skill, part of the partner-built Common Room plugin for Claude, offers three actions. They differ mainly in whether anything is sent and in what else changes.

| Destination | Action | Effect |
|---|---|---|
| Sequence, cadence or flow | enroll_in_sequence | Sends messages now and on the sequence's schedule |
| HubSpot workflow | enroll_in_sequence | Runs the workflow's own automation (property updates, tasks, emails) |
| Salesloft AI email task | enroll_in_sequence | Sends nothing itself; the rep sends the email |
| Salesforce campaign | enroll_in_sequence | Can start the customer's own automation |
| Dialer call list | add_to_call_list | Sends no messages |
| CRM create or update | export_to_crm | Sends no messages; overwrites fields on existing records |
| Outreach prospects without a sequence | export_to_crm | Sends no messages |

The first row spans nine providers: Outreach, Salesloft, HubSpot, Gong, Apollo, Groove, Nooks, Smartlead and Zoom Engage.

Because enroll_in_sequence covers four kinds of destination, its name alone doesn't tell a seller what will happen. The skill has Claude describe a HubSpot workflow as running its own automation rather than as an email send. A Salesloft AI email task is an email written by RoomieAI, which the task's owner reviews and sends from Salesloft.

An export sends nothing, yet it still changes data, since fields on existing CRM records are overwritten.

One restriction holds for all three actions. According to the skill, contacts who have opted out are left out of every audience, so they can't be enrolled, placed on a call list or exported, and they don't show up in previews.